Should the integrity of the server binaries and packages that MCP (Model Context Protocol) clients run locally be handled by the protocol itself, by the registry, or by a companion standard? The MCP Security Interest Group has this question on its agenda with the status "Open" and without a champion. The topic is listed as "Supply-chain integrity: protocol, registry, or companion standard".